Defining a typed structure for the reply that finishes a Claude login, the developer of a swim lesson scheduler needs to know which fields come back and which one identifies the parent who is signing in.

In Sign in with Claude, which is a Beta Service and can change, the back end exchanges the one-time code at `https://auth.claude.com/v1/oauth/token`. An example response looks like this:

```json
{
  "access_token": "EXAMPLE_ACCESS_TOKEN",
  "token_type": "Bearer",
  "expires_in": 3600,
  "id_token": "EXAMPLE_ID_TOKEN",
  "scope": "openid email"
}
```

The field that matters is `id_token`, a JSON Web Token of claims about the user that Anthropic signs. The scheduler validates it first, by verifying the signature and checking `iss`, `aud`, `exp` and `nonce`, and only then uses its claims. Signing a user in does not need `access_token`, so the login code can leave it unread.